**Our dashboard reads `chat_metrics` for a project, and on some days a colleague who was definitely chatting in it seems to vanish from that field. Where did the activity go?**

Look in `chat_cowork_unified_metrics.chat`. When you apply a `project_id` filter to List User Activity (`GET /v1/organizations/analytics/users`, in the Claude API's beta organization analytics API, for Claude Enterprise with a `read:analytics` key), the field used depends on what the member did that day. On any day the member sent a chat message in Chat and Cowork unified, all of their project activity for that day is counted under `chat_cowork_unified_metrics.chat` instead of `chat_metrics`. The rule covers the whole day's project activity, not only those messages. A project-filtered report therefore needs to read both fields.